**Q: What order should eval runs go in when comparing the speed of several Claude effort levels?**

Interleave them. With three levels A, B and C, alternate them in time (A, B, C, A, B, C and so on) instead of finishing every run of A before starting B. Seconds on the Claude API depend on more than the effort setting: traffic load, time of day and the network all affect them. If each level gets its own block of time, a difference in those conditions can look like a difference between levels. Alternating spreads the conditions across all the levels, so the timing gap you see is more likely to come from effort, the setting that controls how many tokens the model spends.